**Permission requests in the Claude Agent SDK for TypeScript**

An application built on the Claude Agent SDK for TypeScript can supply a `canUseTool` callback, which is the host's place to answer permission prompts for tool calls. Several releases between 0.3.178 and 0.3.200 changed what reaches that callback and how a host can respond.

*Who is asking.* Version 0.3.186 added an `agent_id` field to `can_use_tool` control requests. The same release changed how background agents behave: they began forwarding their permission prompts to `canUseTool`, where previously those prompts were denied automatically. Stdin also began staying open while background tasks were running.

*Answering from elsewhere.* Some hosts send the permission response out of band, meaning outside the callback's own return value. Version 0.3.199 added `requestId` to the callback's options so that such a response can be correlated with its request. That release also allowed the callback to return `null`, which suppresses the control response that the SDK would otherwise send automatically.

*Why a call was denied.* Permission-denied advisory messages gained typed denial reasons in 0.3.178. The values `safetyCheck` and `asyncAgent` let code match the cause of a denial programmatically. For workflows, 0.3.199 added a `blocked` field to `workflow_agent` progress events, which indicates that the auto-mode safety classifier blocked an agent.

*Naming the mode.* Version 0.3.200 accepted `'manual'` in SDK inputs as an alias for the `'default'` permission mode. The two strings select the same mode, so `'manual'` does not add a separate permission behavior.